**Checking an MCP server from a script or CI job**

A CI pipeline, a quick shell command, or a coding agent that has just edited a Model Context Protocol server all want a process that sends one request, reports the answer, and terminates. The MCP Inspector provides this through its CLI client. Passing `--cli` turns it on, and `--method` names the one request to make before the process exits.

```bash
mcp-inspector --cli https://api.example.com/mcp --transport http --method tools/list
```